**Q: What wins if the MCP antitrust policy says one thing and the law says another?**

The law wins. When the Model Context Protocol (MCP) Antitrust Policy and the antitrust laws are inconsistent, the antitrust laws preempt and control. "Antitrust laws" here means the applicable state and federal antitrust and trade regulation laws, plus the applicable antitrust or competition laws of other countries. The policy describes itself as conservative. Its intent is to promote compliance with those laws, and it is not meant to create duties or obligations beyond what the laws actually require. If you think you have found a real inconsistency, your own legal counsel is the right person to ask, because the policy provides general guidance only.